Once a session grows long, a screenwriting companion on Claude Mythos 5.1 replaces everything old with a synopsis and resends the last six exchanges word for word. The developer reasons that those six are untouched, so nothing should complain, but the Claude API returns a 400.

This pattern is keep-tail compaction, and it fails the preserved-thinking check on the kept turns. Each `thinking` block's `signature` records every message before it. The thinking in those six exchanges was produced with the full history present, and now a synopsis stands in that place, so the record no longer matches. Claude Mythos 5.1 enforces the check by default on the Claude API, Vertex and Foundry.

Keep-tail compaction has no append-only client-side form without the `compact-2026-09-04` beta (on-demand compaction). Lacking that beta, options include server-side compaction, context editing, or stripping thinking from the retained turns.